**What does reconnect-with-dedup look like in Python for Claude Managed Agents?**

Using the Python SDK with Claude Managed Agents (beta), list the history inside the `with` block, while the open stream buffers. `client` is your SDK client and `session` is the existing session:

```python
with client.beta.sessions.events.stream(session.id) as stream:
    history = client.beta.sessions.events.list(session.id)
    seen_event_ids = {past_event.id for past_event in history}

    for event in stream:
        if event.type == "event_start" or event.type == "event_delta":
            continue
        if event.id in seen_event_ids:
            continue
        seen_event_ids.add(event.id)
        match event.type:
            case "agent.message":
                for block in event.content:
                    if block.type == "text":
                        print(block.text, end="")
            case "session.status_idle":
                break
```

The `event_start` and `event_delta` check comes before the ID check; delta previews aren't enabled on this connection. Known IDs are skipped, and new ones join the set.